**Moving an agent to a new phase with different tools**

A `claude-fable-5-2` agent finishes research and needs a new prompt and tool set for writing. Editing the request parameters right away leaves its compaction block usable, as does switching to another model with on-demand compaction, yet either move can invalidate the thinking in turns retained after the block. Summarizing everything first removes the risk, because nothing is retained when the next request brings the new `system` and `tools`. If an added instruction or a change of available tools is enough, it can go at the end of `messages` instead. Both options belong to Claude API compaction (beta header `compact-2026-09-04`).